A new hire at a board-game rules explainer inherits four sticky notes, in no order, about stopping stored prompts in the company's opted-in AWS account for Claude on Amazon Bedrock. They describe the retention-mode step of offering zero data retention (ZDR) to end customers, which runs like this in each region used:

1. Check each model's `allowed_modes` through `bedrock-mantle`.
2. Note the current mode.
3. Set `none`, which blocks models that would store requests or responses, on `bedrock-runtime` and `bedrock-mantle` separately.
4. Send test requests to models the check didn't find.

Only accounts with ZDR qualify. Stop, leave the mode unchanged and contact the Anthropic account team if the account or project serves Claude Fable or a checked model doesn't allow `none`. If the account or a project was set up for Enterprise Frontier Safeguards, ask that team before changing its mode.